January 22, 2027 is the end-of-life date for two deprecated model IDs in the Claude Messages API. An application that wants to be off them before that date should send its `POST /v1/messages` requests to `claude-opus-5-5`, which is the recommended replacement. The affected IDs are the undated `claude-opus-4-5` and the dated `claude-opus-4-5-20251101`; they share the same deadline and the same migration target, so switching from one of them to the other does not avoid the deprecation.